**Q: Acme manual, desk_agent eval: a policy that lapsed for non-payment doesn't count as financial distress, correct?**

Correct. Step 9.9 of the fictional Acme Insurance manual, part of the desk_agent eval in anthropics/claude-cookbooks, scores the financial distress indicator only on what its row in the section 5.1 fraud table names, and it states that a lapse for non-payment is not one of those signs. The same step narrows another indicator by type of loss: the police report indicator applies only to theft, vandalism and hit-and-run losses. A claim with any other cause of loss gets no points under it.